**`multiple`: a signal to diff the requests yourself**

`multiple` is the kind given in a Claude API preserved-thinking diagnosis when one request makes several edits to the prefix that was already sent. Preserved thinking, on models such as Claude Mythos 5.1 and Opus 5.5+, checks each `thinking` block against the `system` prompt, `tools` and messages before it. The diagnosis header names the cause for the first failing block only, leaving later edits unlisted. The full list comes from running `prefix_diff.py` on the first-break pair, the two requests between which that conversation first broke.